# Troubleshooting product comparisons in Claude in Chrome

These entries cover common snags when Claude in Chrome, the browser extension, compares products from several sites in a Google Doc.

**My product pages were open before I started. How do I hand them to Claude?**
Drag those tabs into Claude's designated tab group. Look for the banner, which marks the group of tabs where Claude is active. Everything inside the group can be read and worked on at the same time, and no manual switching is needed.

**I haven't opened any pages, or I'm unsure what has to be ready.**
Opening each product in a separate tab is one route, and describing the products to Claude is the other. In both cases, make sure you are logged into Google Docs, since that is where Claude writes the draft. Claude finds its own way between tabs.

**Claude keeps requesting approval for websites.**
Prompts before new sites are governed by your permission mode. If you trust a particular website, grant it a site-level permission. The repeated approvals then stop for that specific domain.

**I retype the same instructions for every purchase.**
Ask Claude to save the workflow as a skill, which is a stored set of directions. On the next comparison, type "/" and pick the skill, and Claude follows those directions again.

**My extension shows the classic side panel.**
The saving method differs there. Find an earlier prompt, click the shortcut icon beneath it, and the prompt is kept as a shortcut in place of a skill.